Questions about recent news call for a search, and an application on Claude Platform doesn't have to run that search itself. One entry in `tools` lets Claude search on Anthropic's infrastructure and return cited results within that same response. This Python SDK request to `claude-opus-5-6` shows the entry:

```python
client = anthropic.Anthropic()
response = client.messages.create(
    model="claude-opus-5-6",
    max_tokens=4096,
    tools=[{"type": "web_search_20260209", "name": "web_search"}],
    messages=[{"role": "user", "content": "What happened in lunar exploration this month?"}],
)
```

The entry turns on the web search tool, which is a server tool because Anthropic runs it.